`asString()` on a `JsonField`, the raw JSON form of a response property in the Anthropic Java SDK, returns an `Optional<String>` for checking whether the value was provided as a string. The class also has `asNumber()` and `asBoolean()`. For a value that isn't the documented type, `asUnknown()` combined with `convert(...)` tries to deserialize it into a class of your own, written here as `MyClass`.

```java
import com.anthropic.core.JsonField;
import java.util.Optional;

JsonField<String> id = client.messages().create(params)._id();

Optional<String> jsonString = id.asString();
Optional<MyClass> myObject = id.asUnknown().map(value -> value.convert(MyClass.class));
```